**Every item succeeded, yet reasoning may be missing**

An evaluation submitted as a batch can report success on all items even though some transcripts had edited history. On Claude models with preserved thinking, such as Opus 5.5 and later, the mismatched thinking blocks in those items were dropped, or on some models possibly let through, and no diagnosis header explained it. This is how the Message Batches API behaves whenever the check's `drop_block`/`error` field is left unset. To have such items fail, each one needs the value `"error"` set explicitly.